Under each answer, an aquarium-supply shop's chat widget should list what Claude found online about fish compatibility. The developer searches responses for a `tool_result` block and finds none.

Web search on the Claude API is a server tool, run by Anthropic, and its output arrives in a block type specific to that tool: `web_search_tool_result`. That block follows the `server_tool_use` block that recorded the call, in the same assistant turn, and its `tool_use_id` matches the call's `id`. The widget should pair the two by that value.

An exception arises when Claude also calls a client tool, such as the shop's own stock check, at the same time. The response then ends with `stop_reason: "tool_use"` and shows the `server_tool_use` block without a result. The API runs the search after the widget's next request returns the client `tool_result` blocks.